Check the age of the cache entry and the length of the prompt when an unchanged Claude Messages API request reads few or no cached tokens. An entry that has expired cannot be read, and a prompt under the minimum cacheable length leaves no entry to read. The pattern that points to these two causes is a low or zero `usage.cache_read_input_tokens` alongside `diagnostics: null` from cache diagnostics, on a turn that supplied a real `previous_message_id`.